Priya leads a four-person site reliability team at a logistics company. When something breaks, whoever holds the pager that week digs through dashboards while the Slack thread fills with questions. She wants an extra investigator in those moments but doesn't want to give up the rotation her team already runs.

Claude Tag on-call fits. It puts Claude on call with a team for incident response in Slack, and it's available on the Team and Enterprise plans. Claude watches the team's monitoring tools and posts what it finds, or it joins incident channels and investigates alongside the team. Priya's rotation stays in place: the team keeps its own on-call schedule, and Claude works alongside whoever is on call at the time. Setup happens at `claude.ai/oncall` and applies to the whole organization.